A formal vote is the second decision step in a Model Context Protocol (MCP) working group. It follows lazy consensus, the step in which an announced proposal is accepted unless blocked by its deadline. The vote is triggered when a WG Member (working group member) blocks during the lazy consensus period. It is also triggered on request, either from a Lead or from three or more WG Members.